**Q: My Google Drive is a mess. I figured Claude in Chrome was only for work things like sales and dashboards, so it's no use for tidying my own files, right?**

That assumption is mistaken, because Claude in Chrome can be used to organize files in Google Drive. Claude Academy lists the use case as "Organize files in Google Drive," gives it 15 minutes, and tags it Personal. Work-oriented entries such as the Sales-tagged "Log sales calls to your CRM" appear beside it, but the Drive example is filed as a personal task. Both are at academy.claude.com/use-cases under "More ways to use Claude."